## Design note: where each Claude Code component gets its certificate trust

A corporate proxy that performs TLS inspection can make a Claude Code install fail with certificate errors such as `unable to get local issuer certificate`. The remedy is to trust the proxy's CA (certificate authority), and the setting differs by platform and by stage.

| Stage | Platform | Where to configure trust |
| :- | :- | :- |
| Install script's `curl` downloads | macOS, Linux | `CURL_CA_BUNDLE` |
| `claude install`, run by that script | macOS, Linux | `NODE_EXTRA_CA_CERTS` |
| PowerShell installer | Windows | Windows certificate store |
| API requests from installed Claude Code | macOS, Linux, Windows | `NODE_EXTRA_CA_CERTS` |

On macOS and Linux the install has two stages, so two variables are set. Both point to a PEM file with the proxy's root CA certificate, and the script runs in the terminal where they were exported:

```bash
export CURL_CA_BUNDLE=/path/to/corporate-ca.pem
export NODE_EXTRA_CA_CERTS=/path/to/corporate-ca.pem
curl -fsSL https://claude.ai/install.sh | bash
```

When certificate errors continue, the next step is a fuller file from IT, with both the public root certificates and the proxy's full CA chain, assigned to both variables.

Windows works differently at install time. `irm https://claude.ai/install.ps1 | iex` downloads through .NET, which checks TLS against the Windows certificate store. The proxy's CA certificate has to be in that store before the installer runs, and IT can add it if it is absent.

After installation, `NODE_EXTRA_CA_CERTS` makes Claude Code's API requests trust the corporate bundle. On macOS and Linux, use `export NODE_EXTRA_CA_CERTS=/path/to/corporate-ca.pem`. In Windows PowerShell, use:

```powershell
$env:NODE_EXTRA_CA_CERTS = 'C:\path\to\corporate-ca.pem'
```